# Parameter reference: the EFS storage CloudFormation template

The CloudFormation template that creates a customer-held Amazon S3 bucket for Enterprise Frontier Safeguards (EFS) takes six string parameters, arranged in three groups.

| Group | Parameter | Default |
|---|---|---|
| Values you are given | `OrganizationId`, `RoleDigest` | none |
| Values you are given | `UserProfileId` | empty |
| Your choices | `BucketName` | none |
| Values with a default | `TranscriptsExpiryDays` | "28" |
| Values with a default | `ReviewExpiryDays` | "2555" |

**`OrganizationId`** identifies the Anthropic organization, not AWS Organizations. The roles demand an external id derived from it on each assume-role call, so any other value shuts Anthropic out.

**`UserProfileId`** starts with `uprof_`. Leave it empty unless the bucket serves one customer of a company that offers Claude to its own customers. For such a bucket it is required, whoever deploys, because an empty value lets the roles accept calls for the whole organization, possibly including that company's other customers. If your copy already has a value written in, pass that same value in the command.

**`RoleDigest`** is 20 characters from 0-9 and a-f that make the role names unique. With a `UserProfileId`, you must compute it in bash or zsh:

```bash
printf %s 'anthropic-efs:<OrganizationId>:<UserProfileId>/<BucketName>' |
  sha256sum | cut -c1-20
```

Without one, omit `<UserProfileId>` and the colon before it, or use the Claude Console's value. A wrong digest means Anthropic cannot find the roles.

**`BucketName`** accepts lower-case letters, digits and hyphens but no dots, and it must match the name entered in the Console or given to the registering company.

**`TranscriptsExpiryDays`** runs from 1 to 28. Change it only when Anthropic gives you another number. Review summaries use it too, unless `ReviewExpiryDays` is shorter.

**`ReviewExpiryDays`** is set by adding `ReviewExpiryDays=<days>` to `--parameter-overrides`.